**Platform client classes in the Anthropic PHP SDK**

The Anthropic PHP SDK ships a dedicated client class for every cloud platform through which it can reach Claude:

| Class | Platform |
|---|---|
| `Anthropic\Vertex\Client` | Claude Models on Google Cloud (Google managed) |
| `Anthropic\GoogleCloud\Client` | Claude Models on Google Cloud (Anthropic managed), beta |
| `Anthropic\Bedrock\MantleClient` | Amazon Bedrock (`bedrock-mantle`) |
| `Anthropic\Bedrock\Client` | Amazon Bedrock (`bedrock-runtime`) |
| `Anthropic\Aws\Client` | Claude Platform on AWS, beta |
| `Anthropic\Foundry\Client` | Microsoft Foundry |

Google Cloud and Amazon Bedrock each have two classes, so the name of the cloud alone does not settle the choice.